Subagents in a multiagent session of Claude Managed Agents each have their own event stream, so a dashboard that shows subagent activity first needs to find out which streams exist. The platform calls these per-subagent streams session threads. The operation that enumerates them, page by page, is ListThreads: a `GET` on `/v1/sessions/{session_id}/threads`, exposed in the Python and TypeScript SDKs as `client.beta.sessions.threads.list`. Managed Agents is in beta, under the header `anthropic-beta: managed-agents-2026-04-01`.